A hot-air balloon tour company runs a booking chat in which Claude can call `get_weather`, whose `location` parameter is required. When a call arrives with no location, the developer's code fills in the head office's city, which may be far from the launch site.

Guessing is unnecessary, because Claude can try a call again with corrections. When code finds an invalid tool call in a Claude API response, such as one missing a required parameter, it returns a `tool_result` that states the error and has `"is_error": true`:

```json
{
  "role": "user",
  "content": [
    {
      "type": "tool_result",
      "tool_use_id": "toolu_01A09q90qw90lq917835lq9",
      "content": "Invalid call: 'location' is required but was not provided",
      "is_error": true
    }
  ]
}
```

The `tool_use_id` matches the `id` of the faulty `tool_use` block. This `user` message goes after an `assistant` message with the response's unchanged `content`.